Acme Insurance is the fictional insurer in the Claude Cookbook's latency optimization guide for the Claude API. It runs one claims agent in two products and requires at least 95% of tasks to be correct in both. The latency metric differs by product. Acme's voice phone line is judged on p90 (90th percentile) time to first token, or TTFT, because it can't tolerate long silences. Its chat agent is judged on p50 (median) time to last token, or TTLT, because longer sessions are acceptable on hard cases. These targets are Acme's own, not general recommendations.